**New to this API. I can see a total per person, but how do I tell which models or products each person used?**

Use the `group_by[]` parameter of `GET /v1/organizations/analytics/user_usage_report`, the legacy per-user token report for Claude Enterprise organizations. It breaks each user's row out by the dimensions that you name, so one user may span several rows. It accepts the same values as the bucketed `/usage_report` endpoint: `claude_tag_category`, `claude_tag_user_id`, `context_window`, `inference_geo`, `model`, `product`, `rbac_group_id`, `slack_channel_id` and `speed`.

```
GET /v1/organizations/analytics/user_usage_report?starting_at=2026-03-01T00:00:00Z&group_by[]=model&group_by[]=product
```

One combination isn't allowed: grouping by `claude_tag_user_id` cannot be combined with `group_by[]=rbac_group_id` or the `rbac_group_ids[]` filter.